Which key does the `ant` CLI send to your own Managed Agents server? On a self-hosted Claude Managed Agents install on Kubernetes, it sends the server API key, which you read from the cluster and base64-decode. In a terminal separate from the one forwarding port 8400, set the base URL to the forwarded port and fill `ANTHROPIC_API_KEY` from the `cma-server-keys` Secret. An install whose server values set `earlierNames: true` uses other object names than the ones below.

```bash
export ANTHROPIC_BASE_URL=http://127.0.0.1:8400
export ANTHROPIC_API_KEY=$(kubectl -n cma-server get secret cma-server-keys -o jsonpath='{.data.CMA_SERVER__API_KEY}' | base64 -d)
```